**Pre-approving tool calls in the Claude Agent SDK**

When calls to a particular tool should be approved ahead of time, add its name to the allowed tools option: `allowed_tools` in the Python Claude Agent SDK, `allowedTools` in TypeScript. Certain calls are approved by no allow rule, and listing a tool does not cover those. Because this is a permission setting rather than an availability setting, an unlisted tool's calls are handled by the permission flow. Here `weather_server` is a server built with `create_sdk_mcp_server`.

```python
from claude_agent_sdk import ClaudeAgentOptions

options = ClaudeAgentOptions(
    mcp_servers={"weather": weather_server},
    allowed_tools=["mcp__weather__get_temperature"],
)
```